Months after launch, a company serving Claude through Amazon Bedrock signs another customer who wants Enterprise Frontier Safeguards (EFS). Which eligibility list applies? The newest one, because new end customers are checked against Anthropic's latest list. The company has a second standing task that covers each of its end customers, which is tracking their approval status. Both tasks are part of keeping EFS access working.